`Anthropic.Models.Beta` is the namespace where the Anthropic C# SDK for the Claude API keeps its shared beta constants. It is distinct from `Anthropic.Models.Beta.Messages`, which holds beta-endpoint types such as `BetaMessage`, and from `Anthropic.Helpers.Beta`, which holds beta helper utilities such as `BetaToolRunner`. The constants are imported with this directive:

```csharp
using Anthropic.Models.Beta; // shared beta constants
```